# Design note: a fleet script that reports Claude Desktop migration status

**Goal.** Report, from a device-management tool, how far each computer has come in moving Claude Desktop from a cloud provider to Claude Enterprise.

**Data source.** Claude Desktop 4.16336.0 and later write `history-import-status.json` for each user and keep updating it while the migration runs. Its `schemaVersion` is `1`.

**Where to read.** The file is in the `Claude` data folder used by Claude Enterprise. The `Claude-3p` folder is the wrong place.

| Platform | Folder |
|---|---|
| macOS | `~/Library/Application Support/Claude/` |
| Linux | `~/.config/Claude/` |
| Windows | `%APPDATA%\Claude\` |
| Windows, Anthropic's MSIX installer | `%LOCALAPPDATA%\Packages\Claude_pzs8sxrjxfjjc\LocalCache\Roaming\Claude\` |
| Windows MSIX, data moved out of the package | `%LOCALAPPDATA%\Claude-Data\claude_pzs8sxrjxfjjc\` |

Because the file is per user, a script running as SYSTEM or root has to visit every user's own folder.

**Which records count.** An entry appears under `imports` when a Claude account signs in to the organization in that Windows, macOS or Linux user account. The script keeps entries whose `organization` equals the organization ID and should compare in lowercase, since `account` and `organization` are stored that way. Finding none means the user hasn't signed in yet, Anthropic has paused the migration, or something is blocking it.

**How to report `state`.**

* `complete`: all steps that apply on this computer have run. Show `completedAt`, the time Claude first found the entry complete.
* `in_progress`: show `pending`, the steps still to run.
* `nothing_to_copy`: show `reason`. Whatever remains in `pending` won't run.
* `unknown`: flag it for the Anthropic account team. Claude can't read its own migration record and has stopped migrating for this user.